**Why rebuilding requests from database models misleads a diagnosis**

Exporting conversations from an application's ORM or domain objects is a convenient way to assemble test data, but it conceals the thing under investigation. When the Claude API invalidates a preserved `thinking` block, the cause can be re-serialization: history that changed on its way from stored objects back into a request. Data regenerated from those objects does not reveal that change, even though the prefix check on the real traffic detected it. Record the requests as they are sent instead, which means capturing at the HTTP layer.